**The LegalZoom plugin: automated review paired with licensed attorneys**

The LegalZoom plugin, which appears in the Claude plugin marketplace, offers AI-powered legal assistance for business and personal needs. It joins two services: an automated review of a contract, and a consultation with a human attorney.

The automated half is contract review with risk assessment. The plugin picks out critical clauses and potential issues and presents them through a RED/YELLOW/GREEN risk framework. Its command for this work is `/review-contract`. Given a contract, the command determines what type of agreement it is and extracts the governing jurisdiction. It then evaluates key provisions, among them liability, intellectual property (IP), confidentiality and payment terms. Clauses that need negotiation are flagged, and the command recommends attorney review when that is warranted.

The human half comes in when professional expertise is needed. At that point the plugin connects the user to LegalZoom's network of licensed attorneys.

The plugin's listing draws a line between the two halves. It states that all AI-generated analysis includes confidence scores along with clear disclaimers that the analysis does not constitute legal advice. A reader of a `/review-contract` result therefore sees an automated risk assessment with its confidence scores and its disclaimer, while the consultation is a separate step that involves a licensed attorney from LegalZoom's network.